Before a team meeting, Tomás wants to grade his question-answering pipeline from start to finish. He wonders how long to wait and what score counts as normal.

The Claude Cookbook's retrieval augmented generation (RAG) guide, published July 2, 2024, recorded such an end-to-end evaluation, in which a judge model checks each generated answer against a reference. It covered 100 questions at roughly 5 seconds each and periodically printed a running accuracy:

```
Processed 70/100 questions. Current Accuracy: 0.6429
```

That run used Claude 3 Haiku for generation and Claude 3.5 Sonnet as judge, so Tomás should expect different absolute values on current models and should not treat 0.6429 as a target. Running the evaluations in full can also hit rate limits depending on usage tier, and he can skip the full end-to-end evaluation to conserve tokens.